**Writing a parser for Claude's Usage and Cost Analytics API. Can my usage and cost code share one row model?**

Mostly, yes. Both endpoints of this beta API build each row from three parts. The period comes from `starting_at` and `ending_at`. The dimensions, such as model or workspace, all sit in `group`. Only the metrics object changes its name: `GET /v1/organizations/analytics/usage` puts the metrics in `usage`, and `GET /v1/organizations/analytics/cost` puts them in `cost`.

With the Python SDK, a usage row reads like this:

```python
import anthropic

client = anthropic.Anthropic()

rows = client.beta.organization.analytics.usage.list(
    starting_at="2026-09-01T00:00:00Z",
    ending_at="2026-09-08T00:00:00Z",
    group_by=["model"],
)

for row in rows:
    print(row.starting_at, row.ending_at)  # period
    print(row.group.model)                 # dimension
    print(row.usage.total_tokens)          # metric
```

A shared model therefore needs the two timestamps, the `group` object, and one metrics field per endpoint.